An owner who directly requests a Canva-designed email is meant to get an explanation and an alternative instead of a design. Claude is instructed to say that emails stay text-only because the Canva email path produces placeholder graphics, to suggest that the owner build the email directly in Canva, and to offer help with writing the copy. That instruction comes from the gotchas file of the canva-creator skill, which belongs to Anthropic's small-business plugin.